**One model across the Claude API and cloud platforms**

Teams building on Claude in Microsoft Foundry, Claude Models on Google Cloud (Google managed), Claude Platform on AWS, or Claude in Amazon Bedrock can reach a model that is also served directly by the Claude API. Users of the Dreams research preview have been able to use it since August 1, 2026. That model is Claude Opus 5.